`tool_result` blocks are where tool output, retrieved documents, and other third-party content belong in the Claude Messages API. That material must not be moved into a mid-conversation system message, the `"role": "system"` entry that can appear in `messages` on supported models such as Claude Opus 5.6. When such a message relays input, the input should come only from the conversation's own end user. A search result or a test log therefore stays inside the `tool_result` block that delivers it.